Amara has a list of small clean-ups for her university's help-desk agent: two lines to cut from its main instructions, one unused skill to drop and a tool's wording to rewrite. She asks whether to slip them in one by one.

Step 5, Upkeep, of Anthropic's single-agent-loop-kit says to gather one round of such edits into one change. The reason is reach: editing the system prompt, removing a skill or rewriting a tool description changes what every task sees. That single change gets its own variant and a comparison with the last kept variant. It also comes with checking in on both sides of the run. Before the run, the check-in covers its size. After the run, Amara decides whether to keep, fix or revert the change.